A smaller team that needs to start using Claude Code quickly, and would like to sign up by itself, is the best fit for Claude for Teams. Organization-wide Claude Code configuration is available on this self-service plan through server-managed settings. Alongside that, the team gets single sign-on (SSO), admin tools, billing management and collaboration features.